Tomasz, a build engineer at a logistics firm, is reviewing dependencies before approving the Claude Agent SDK for Python. He has heard that it can keep conversation transcripts in S3, Redis or Postgres, so he expects a pile of database and cloud client libraries to come with the install.

That doesn't happen. The reference adapters for the `SessionStore` protocol, the SDK's interface for storing session transcripts, sit in the repository's `examples/` directory and not in `src/`. This placement keeps the SDK package free of heavyweight optional dependencies, so a team installs only the backend client it needs.

The adapters are still tested. The SDK's test suite imports and exercises them to prove that `SessionStore` generalizes beyond the in-memory default, and each one passes the full 13-contract conformance suite. Tomasz should note that they remain reference code and are not maintained for production.